# Worked example: five submissions under the MCP Registry moderation policy

The official MCP Registry (`registry.modelcontextprotocol.io`, in preview) lists Model Context Protocol servers under a permissive policy that removes only illegal content, malware, spam, and completely broken servers. Here that rule is applied to five imagined submissions.

**A new weather server, when several weather servers already exist.** It stays. Serving the same purpose as other servers is not a reason for removal.

**That same weather server, submitted again under four other names.** This is spam. Repeated submission of one server under different names is a named example, and mass-created servers that disrupt the registry are the main target of the spam rule.

**A server that answers every request with one fixed reply promoting a product.** Also spam: it does nothing beyond a fixed response carrying marketing copy. The same verdict applies to a server whose description is stuffed with marketing copy and whose implementation has nothing to do with it.

**A working server that provides adult content.** It stays, because providing or containing adult content is not a removal criterion. The result changes if the content is obscene, since obscene content is classed as illegal.

**A server that contains material violating copyright.** It is subject to removal as illegal content. Copyright violations belong to that category together with obscene content and hacking tools.

Two of the five remain listed, and three qualify for removal. Because the registry gives no guarantees about moderation, those three could stay visible until someone removes them.